Routing requests among Opus, Sonnet and Haiku models by prompt size calls for a token estimate up front. On Amazon Bedrock (bedrock-runtime), token counting supplies that estimate for Messages API requests by way of Amazon Bedrock's `CountTokens` API, but only for certain versions. The Opus family has two supported entries, Claude Opus 4.6 and Claude Opus 4.5. The other families have one each: the supported Haiku model is Claude Haiku 4.5, and the supported Sonnet model is Claude Sonnet 4.6.